**Q: I can see `prompt.id` in Claude Code's OTel logs, but it never shows up on the metrics. What flag adds it?**

It can't be added there. Claude Code attaches `prompt.id` only to events, never to metrics, because it would cause unbounded cardinality, meaning an unlimited number of distinct attribute values. The same rule covers `workspace.host_paths`, `workflow.run_id`, `workflow.name`, `agent_id` and `parent_agent_id`.

On events, `prompt.id` is a UUID that correlates a user prompt with all subsequent events until Claude Code clears or replaces it, so per-prompt analysis belongs in your events data. `workspace.host_paths` is a string array listing the host workspace directories selected in the desktop app.